**In an Inspector CLI `--load-workers` run, Ctrl+C still gave me a summary. Same deal with `mcpdo tools/call --load`?**

No. When you press Ctrl+C during an mcpdo load run, you get no summary, because the caller that would have received it has gone. What Ctrl+C does do is end the run cleanly inside the daemon: no further calls are started, the calls still in flight are cancelled, and the connection becomes available for other commands immediately.

If you need numbers from an mcpdo run, let it reach the end of its `--load-duration` or `--load-requests` rather than interrupting it.